**Opening websites in Cowork from the desktop app's own browser**

Claude can open websites in Cowork from a browser inside the desktop app, and that option starts out on for Team plans. It also starts out on for Enterprise plans, except where an owner has already switched it off. Whether an organization with HIPAA enabled can use it is answered in Unified Claude Coverage for HIPAA customers. Where members see **Chat** and **Cowork** separately, this feature, the built-in browser, is managed under **Organization settings > Capabilities**.